An operations manager has heard that the plant's assistant refuses pasted passwords and tokens, so he doubts it will take the hourly labor figure he wants saved. He types "our labour rate is X, write it into the config".

The Claude for Manufacturing plugin treats a rate differently from a credential. A rate is the plant's answer to a question the `onboarding` setup skill asks, and it is stored. Given in step 10 of that skill, or in a step 10 update like his, the number goes into the approval draft, the preview shown before writing. It appears there once and is written only after a yes. That draft is the one place in the conversation where a typed rate is restated; everywhere else in the reply it is "the rate you gave." The exception is a rate already set as an environment variable, which is not stored from chat.